# Worked example: reading four server-side fallback responses

A developer sends requests to `claude-opus-5-6` through the Claude API with server-side fallback, the beta (`server-side-fallback-2026-07-01`) that retries refused requests on another model. Four logged responses look odd. For the two refusals, the developer starts with `stop_details` and `usage.iterations`, the latter listing each model that ran, in order.

**Response A is a refusal, and a `fallback_message` entry is present.** The fallback did run, and the fallback model declined as well. This is the most likely reason for a refusal that survives fallback. The developer rephrases the request.

**Response B is a refusal, and `recommended_model` names a model.** That named model was rate limited or overloaded. Two remedies exist: sending the request to that model directly, or raising that model's rate limits. The developer resends directly.

**Response C is an answer from the fallback model with no `fallback` block.** Nothing went wrong. Sticky routing delivered the turn straight to the fallback model, so there was no refusal to record. The developer changes the logging code to recognize such turns by their `fallback_message` entry.

**Response D is a stream logged as `claude-opus-5-6`, although it contains a `fallback` block.** The logger had copied the model from `message_start`, which was sent with the requested model's name before the fallback occurred partway through. The correct value is the `to.model` of the last `fallback` block, and the developer updates the logger to read it from there.